**Our scheduling tool has a fiddly schema, so we teach it by example. A colleague insists it must stay non-deferred or Claude will see only the schema. Is she right?**

No, the examples aren't a reason to keep it loaded up front. Tool use examples, the sample inputs in a tool's `input_examples` field, work with the Claude API's tool search tool. A tool marked `defer_loading: true` stays out of the context window until Claude discovers it through search. At that point, the API expands the tool's `input_examples` along with its definition, so Claude receives both. A better reason to leave the tool non-deferred is frequency: keeping your 3–5 most used tools loaded lets Claude call them without searching first.